**Check with bash, report once, skip the story**

Agents that handle one slice of a parallel job in Anthropic's orchestration mode example for the Claude API are told how to work before they see their subtask. They learn that other agents are running alongside them and that their assignment is one subtask only. They are asked to look into it directly and to confirm facts by running bash commands. Finishing means a single call to the `report_findings` tool, and the last instruction reads "Return findings, not narration." In the Python code, these instructions form a dedicated system prompt stored in `subagent_system`.